The brewing division of a drinks company has its own organization inside a Claude Enterprise tenant. Its developer needs programmatic access to that division's activity and nothing from the sister divisions, and has been hunting through the Claude Console for the right screen.

What fits is a single-organization Compliance Access Key for Claude's Compliance API, which can access that one organization only. It is created in claude.ai, not in the Claude Console, by the organization's primary owner or an organization owner, once the Compliance API is enabled:

1. Sign in to claude.ai and open **API** under **Organization settings** (claude.ai/admin-settings/api-access).
2. Find the **Keys** section and click **Create key**.
3. Name the key and select one or more scopes, such as `read:compliance_activities` for the Activity Feed.
4. Click **Create**.

The secret starts with `sk-ant-api01-` and appears in full only once.